**Mailtrap MCP: which tools handle test messages?**

Three tools in the Mailtrap MCP (Model Context Protocol) server deal with email messages in the sandbox, which is Mailtrap's email testing environment:

- `send-sandbox-email`
- `get-sandbox-messages`
- `show-sandbox-email-message`

As the names indicate, the first sends an email in the sandbox, the second gets sandbox messages, and the third shows a sandbox email message. They are distinct from `send-email`, the server's tool for sending email outside the sandbox. All of them appear in the tool list on the Mailtrap plugin's page in the Claude marketplace.